REFERENCE-DATA.md is the guide to data sources for the fraud-detection skill in Anthropic's anthropics/healthcare repository. It describes itself as the map for three situations: the download script `scripts/fetch-reference.js` fails, a source moves, or someone needs a table that isn't wired yet. Two other files carry the finer detail. The `SOURCES` definition inside `scripts/fetch-reference.js` holds the full per-source ingest spec, and `scripts/CLAUDE.md` records per-source CSV quirks.